**Data location only decides where things get stored, right? It shouldn't touch what I can do with a Claude Tag Bundle.**

It does touch it. An organization that stores data outside the US counts as one of the Claude Tag "organizations with restricted changes," and that is the group behind the warning that some organizations can't add plugins to a Bundle, the object that gives Claude tools in Slack.

Be careful with removals too. An update through the Claude Tag API replaces the Bundle's whole plugin list and drops whatever you leave out, and an organization with restricted changes might be unable to add any removed plugin back. The Claude Tag API is in beta and limited to Claude Enterprise organizations.